**Deployment (Claude Managed Agents)**

A deployment in Claude Managed Agents, a beta part of the Claude API, is a configured instance of an agent. It binds the agent to everything needed for autonomous operation: an environment, credentials, initial events and a schedule. Of these, the schedule is optional. The API represents a deployment as a `BetaManagedAgentsDeployment` object.